**Is EFS the only alternative when a Legacy ZDR workspace can't use the Cyber Verification Program? We haven't adopted EFS.**

There are two storage options, so EFS isn't the only route. When a workspace on Legacy ZDR has no data retention exemption covering the Cyber Verification Program, send the requests that need the program from a workspace that meets both of these conditions:

1. The program is turned on for it.
2. It uses either Enterprise Frontier Safeguards (EFS, the beta offering that keeps stored prompts and responses in your own cloud account) or Anthropic-managed storage.

In your case, a workspace on Anthropic-managed storage with the program turned on fits. Requests that still come from the Legacy ZDR workspace get standard cyber safeguards, without the Claude Mythos models that come with the program.